**Combining output quality guidelines with process steps**

Output quality guidelines and process steps often appear together in professional prompts for Claude. The guidelines control the format and content of the output. The steps make sure Claude thinks through the problem thoroughly before responding. According to the Claude Academy course Building with the Claude API, the combination delivers consistent results along with confidence that Claude considered all the important factors in reaching its conclusion.